A proposed restock meets the store's guardrails at two moments, first at staging and then at application, and so do proposed campaigns, promotions, price changes, and listing updates. Examples of those guardrails are protected fields, campaign budget, restock size, promotion depth, and maximum price move. The operator views the proposal on a preview card, and the server generates its ID. In Claude for commerce, the open-source commerce agent blueprint, every write from the merchant agent takes this form, known as a staged change.